**Q: IT just rolled out a cloud gateway, and my old API key no longer signs me in to Claude Code. A coworker on Bedrock wasn't asked to do anything. What's going on?**

IT has probably set `forceLoginMethod` to `"gateway"` in a managed source on your machine. That value sends people to a cloud gateway instead of a first-party login, and Claude Code then doesn't accept a leftover login, an API key, or an `apiKeyHelper` credential as a sign-in.

Two kinds of session don't need the gateway sign-in. One selects a cloud provider through `CLAUDE_CODE_USE_BEDROCK` or a similar environment variable, which likely describes your coworker. The other has its provider supplied by the host app, such as Claude Desktop on 3P.